`stop_details.category` is the Messages API response field that names the refusal category when the safety classifiers of Claude Opus 5.6 decline a request. Java and PHP spell it `stopDetails.category`, while C# and Go spell it `StopDetails.Category`. The same response carries `stop_reason: "refusal"`, so test the stop reason first and then look at the category. In Python, the test looks like this:

```python
response = client.messages.create(...)

if response.stop_reason == "refusal":
    # Handle refusal appropriately
    pass
```